**We can't keep a connection open from our backend and we'd rather not poll. Is anything push-based available for Claude Managed Agents sessions?**

Yes, webhooks. They are the third way to receive events, next to streaming and polling. You register an HTTPS endpoint in the Console, and Anthropic POSTs session state transitions to it. Two properties should shape your handler. Payloads are HMAC-signed, so there is a signature to check. They are also thin and contain IDs only, so a delivery will not include the agent's messages or tool output. For event content, read the paginated list at `GET /v1/sessions/{id}/events` after the webhook arrives.